Stripping out any student, staff, or personnel data and selecting an appropriate tool are two things an educator confirms before working with AI on an exercise task in Claude Academy's AI Fluency for K-12 Educators course. The task itself should be real, substantive, due within a week or two, and one where AI might genuinely help. Notes on what "done" means and on which parts remain the educator's own come first as well. These steps form Part I, "Choose your task," of the end-to-end 4D (Delegation, Description, Discernment, Diligence) workflow exercise.